**Three Claude Code features that need Team or Enterprise**

Moving from Pro to Max or Ultra doesn't unlock every Claude Code feature. Some require a claude.ai sign-in on a Team or Enterprise plan, and three of those are Claude Approvals, PR Steward, and Code Review. A Max or Ultra subscriber has no access to them, just like a Pro subscriber. Enterprise organizations should also note that applying the HIPAA configuration disables some plan features.